# Support case: the approver left, and then requests stopped

**Feature:** Linked billing (beta on the Claude API), which charges a product's Claude usage to a customer's own Claude organization.

**Report.** A customer, Acme, wrote that the product's Claude features had stopped working. The Acme employee who had originally approved the developer's OAuth app left the company the week before, and Acme assumed that the link had gone with them.

**First finding.** The departure couldn't explain it. Linking creates a connection between the customer's Claude organization and their user profile, the developer's record for that customer. The connection is the organization's, not the approver's, and it survives when that person leaves.

**What support checked next.** The Claude API was refusing requests marked for Acme to pay. Such refusals usually have one of these causes:

- Acme hit the spend cap that it set for the app, or Acme's organization hit its monthly spend limit.
- No credit on Acme's account could pay for the request.
- The connection had ended.

**Cause.** During a cleanup, Acme had unlinked the app. That is one of three usual endings for a connection. In the other two, an Admin of the developer's organization unlinks the customer in the Claude Console, or the developer's back end ends the connection through the API. Nobody on the developer's side had noticed, because Anthropic sends the developer no notice when a customer unlinks.

**Cost.** The refused requests never fell back to the developer's bill: when Anthropic can't bill the customer, the API refuses the request. The developer chose to resend the urgent ones as requests that it paid for itself.

**Follow-up.** The back end now checks whether customers are still linked.